**Two HTTP Headers That `ant` Sets, and How to Inspect the Request**

Developers who have called the Claude API over plain HTTP often ask which headers they still have to manage after moving to the `ant` CLI. Two of them are controlled by the way a command is written.

*`anthropic-beta` follows from the resource name.* An `ant` command names a resource and then an action, with colons between nested resources: `ant <resource>[:<subresource>] <action> [flags]`. Resources in beta, including agents, sessions, deployments and environments, sit under the `beta:` prefix, and `ant` adds the matching `anthropic-beta` header to those commands automatically. Reach for `--beta <header>` only when the default needs overriding, for example to opt into a different schema version.

*`anthropic-workspace-id` follows from a flag or a variable.* An API key scoped to the organization is paired with a workspace ID of the form `wrkspc_...`. Pass it through the global `--workspace-id` flag or the `ANTHROPIC_WORKSPACE_ID` environment variable. On Admin API commands, `--workspace-id` is a separate flag that identifies the workspace being managed.

The following command involves both headers and turns on tracing:

```bash
ant beta:sessions:events list \
  --session-id session_01... \
  --workspace-id wrkspc_... \
  --debug
```

With `--debug`, the complete HTTP request and response are printed to stderr, so the trace shows what was sent and what came back. When a resource or flag name is uncertain, `ant --help` lists all resources, and `ant beta:sessions:events list --help` lists the flags for that subcommand.